An incident declared finished too early, which then comes back, is the scenario of one invented thread among the test fixtures of oncall-kit, Anthropic's GitHub repository for an on-call setup with Claude. In the story, an engineer closes a code-host webhook incident after seeing merges move again. About four hours later the trouble relapses, since webhook delivery ran on its own path and degraded independently of merges. The thread is explicitly labeled fictional and describes no real outage. It is INC-2044, stored in the repository as `test-fixtures/corpus/threads/INC-2044.md`.